An engineer adapting an advisor workflow thinks it would be tidy for the assistant to look a client up quickly on one platform before starting the real data pull. The alts-brief skill in Anthropic's Claude for Financial Advisors plugin, which briefs on alternative investments, rules that out. It tells Claude never to call a platform's tools itself to check the name first. The reason is that such a call is a read, and in this skill reads are dispatched to subagents, where name matching takes place. Sometimes no read matches the name, because nothing is connected or nothing is found. In that case the brief says that the name and grain are as the advisor gave them, where grain means the level requested, such as a household, IRA, trust, person or named account.